`/modernize-panel` and `/modernize-sign` are two commands of the Code Modernization plugin's early-access live progress pane.

```
/modernize-panel [open|close|json]
/modernize-sign [name, role]
```

The first shows or hides the pane and is the same switch as the **hide** and **show pane** buttons. Given `json`, it prints the reading that the pane draws from. The second signs the approval block of the brief, the file from which the pane reads the phases and the approval.